**Q: I'm new to MCP. What was the extensions proposal trying to accomplish, in plain terms?**

SEP-2133, the Model Context Protocol (MCP) proposal created on 2025-01-21, set up a lightweight framework for adding to MCP through extensions that are optional and composable. It supplied two things for them: a governance model and a presentation structure. The aim was to let the MCP ecosystem evolve while the core protocol remained stable. People could experiment with new capabilities without every implementation being forced to adopt them, and the community got clear extension points for proposing, reviewing and adopting enhanced functionality. SEP-2133 has Final status and records the design as accepted, so check the current MCP specification for today's requirements.